A game studio generates huge lore documents from a job runner that kills any task long before an hour has passed. Claude's output is cut off from the client side, and the work is lost. Resumable Messages (beta, Claude API) fit this case, because the API can pause a turn at the server timeout and return a resumption token for a later request.

If a request can't run for 60 minutes, shorten the server timeout so that the turn pauses sooner. The studio's runner then sends the complete blocks back with the token in a new task, and Claude continues from where it stopped. One related setting needs checking: a client that limits the time of a whole request should set that timeout to the server timeout or higher, so that it waits for the response.